`BetaMessageThreadParam` is the type in the Claude API's beta Messages reference that describes server-held conversation state, which the reference calls a Thread. It is a union with two members, `BetaThreadCreateParams` and `BetaThreadContinueParams`. Using a Thread leaves the shape of the response unchanged.

```
BetaMessageThreadParam = BetaThreadCreateParams or BetaThreadContinueParams
```